**Our log pipeline ingests Managed Agents events. When a workflow run dies, is there a field I can write straight to the logs, or do I need to scrub it?**

You can log `result.error.message` as it is. In Claude Managed Agents (beta), a workflow run is the execution of a program that an agent wrote to run many agents, and its last event is `workflow_run.status_ended`. When the run fails, that event's `result` nests an error object:

```json
{"type": "error", "error": {"type": "timeout_error", "message": "..."}}
```

The outer `type` says that the run ended in error, the inner `type` names the kind, and `message` is safe to log. In this example, `timeout_error` means that the run reached its lifetime limit. A `workflow_run.error` event with the same error arrives before `workflow_run.status_ended`.